Clients know a certain real estate agent by his warm, brief way of writing. He falls behind on replies during busy weeks, yet he doesn't want answers that sound like they came from someone else.

Auto Drafts, a feature of the Superhuman Mail plugin in the Claude marketplace, is aimed at this. The plugin's listing says that Auto Drafts "Drafts replies in your own voice, so you can respond faster." For the agent, the voice is the point: the stated purpose is speed, and the draft is meant to read as his own writing. Superhuman Mail works with Gmail and Outlook, and its listing groups Auto Drafts with two other features for keeping up with email: Auto Labels, which separates mail needing a reply from FYI mail, and Auto Archive, which moves low-priority mail out of the inbox.